A QA engineer, Sofia, has Claude launch a long end-to-end suite in a Claude Code cloud session on an Anthropic-hosted environment. The wait expires with tests still going, and she wants to know whether the run is lost.

Not necessarily. When a command reaches its timeout, Claude Code can move it to the background, where it can keep running until Claude Code stops it at its background time limit. If the suite needs longer than that limit allows, Sofia can set `BASH_DEFAULT_TIMEOUT_MS` above `1800000` milliseconds in the environment's variables, for example:

```text
BASH_DEFAULT_TIMEOUT_MS=2400000
```

A value above `1800000` lengthens the background limit as well as the foreground default, so both change together. Cloud sessions are available on Pro, Max, Ultra, and Team plans, and to Enterprise users whose seat includes Claude Code.